A product manager has been given edit access to a page a colleague shared. He asks Claude Code to revise it and wants one updated page, with clarity about who can see it. Claude Code 2.1.275 made several changes to the Artifact tool, which publishes and reads such pages, called artifacts. The tool's guidance was improved so that Claude updates a shared artifact in place when the user was given edit access, instead of publishing a separate copy. Publish and read results now say who can open the page and what the owner's Share menu offers. If the manager later creates a new artifact, the first publish asks for a one-word tab icon instead of an emoji favicon.